**What survives a teardown and what doesn't**

An external database survives the removal of self-hosted Claude Managed Agents from a Kubernetes cluster. So do the underlying disks of deleted volumes under a `Retain` reclaim policy, which need manual deletion. Session files don't survive: recent and long-lived sessions alike lose their `/workspace` volumes, and anything needed has to be copied out in advance. Secrets go too, as does a database hosted next to the stack. The dividing line is the pair of namespaces that the uninstall deletes whole, `cma` and `cma-server`.